John Kennedy, formerly founder and CEO of Mesa (acquired by Panorama in 2023), described data fragmentation as a leading problem for schools in Anthropic's Panorama case study. "One of the biggest challenges for school districts is that their data is fragmented across different systems," he said. Kennedy added that student grades, assessment results and screening data all exist in separate places, which makes a complete view of how students are performing nearly impossible to get.